# How the Claude Compliance API reports credential problems: 401, 403 and 404

A credential failure on the Claude Platform Compliance API can surface under three HTTP status codes. Which one arrives depends on what the request carried.

**401 Unauthorized** applies when the request presented one of the two expected key types and that key did not authenticate. The two types are the Compliance Access Key, which starts with `sk-ant-api01-...`, and the Admin API key, which starts with `sk-ant-admin01-...`. The body's `error.type` is `authentication_error`.

**403 Forbidden** applies when the key in `x-api-key` is valid but holds none of the scopes that the endpoint accepts. A scope is a named permission carried by a key. The type is `permission_error`, and the message compares the key with the endpoint:

- `Got:` lists the scopes on the key.
- `Needed one of:` lists the scopes of a read endpoint, any one of which is enough.
- `Needed:` names the scope that a delete endpoint requires.

Because both sides are printed, a developer can diagnose the mismatch without opening the Claude Console or claude.ai.

**404** is the least expected of the three. A request with no key at all, or with a key of some other type, receives a 404 "Request not authenticated" error rather than a 401. This holds on every endpoint apart from organization settings and Security posture.

One request works without a key: a flagged message read that sends an access token. For that call, a 401 describes the token, which is invalid, expired or revoked.

Clients should branch on the status code and `error.type`, which are part of the API contract, since message wording might change over time.